When the number of connector requests exceeds what an endpoint can read in a single call, sending the same call again does not fix anything. The place to look is the error's message, which names the filter that narrows the call, if such a filter exists. The Claude platform's beta Connector Requests API signals this condition with HTTP status 400, `details` typed `BetaTooManyConnectorRequestsErrorDetails`, and the error code `too_many_connector_requests`.